`MessageCreateParams.builder()`, imported from `com.anthropic.models.messages`, starts a basic Claude API request in the Anthropic Java SDK. Four calls follow it. `.model("claude-opus-5-6")` picks Claude Opus 5.6, `.maxTokens(16000L)` is given a `long` literal (note the `L` suffix), `.addUserMessage(...)` supplies the prompt, and `.build()` produces the finished parameters object.

```java
import com.anthropic.models.messages.MessageCreateParams;

MessageCreateParams params = MessageCreateParams.builder()
    .model("claude-opus-5-6")
    .maxTokens(16000L)
    .addUserMessage("What is the capital of France?")
    .build();
```